A data analyst who maintains an adoption dashboard saw the number of distinct Claude users drop sharply in the last week of December 2026, although the number of tasks looked steady. Her manager asked whether people had stopped using the app.

The drop could come from the way users were identified. For third-party (3P) deployments, Claude Desktop v20.3155.1 (2026-12-24) changed the OpenTelemetry data of tasks: all tasks on a computer began to share one `user.id`, instead of one for each task. Counts of users can fall as a result. Before the update, five tasks on one computer produced five `user.id` values, and afterwards they produced one. The analyst marked the update date on her chart and stopped comparing distinct `user.id` counts across it.